The tax-season-organizer skill in Anthropic's Small Business plugin begins its quarterly estimate example from year-to-date net ordinary income, meaning gross income minus operating expenses on the QuickBooks profit and loss statement. For January 1 through March 31, 2025, the fictional business shows USD 48,000 minus USD 12,500, or USD 35,500. The example multiplies that first-quarter net profit by 4 to reach USD 142,000 for the year, labels the result a rough annualization, and flags that income may be seasonal.